One service at a car rental company is written in Python with the Anthropic SDK, and another is a shell job that calls the `ant` CLI. A third assembles raw HTTP requests. All three will label claude.ai projects with cost codes in the company's Claude Enterprise organization, and the developer wonders which of them needs an extra header.

Claude Enterprise project tags are in beta, and every request to the project tag endpoints has to carry `ce-project-tags-2026-10-09` in the beta header. The raw HTTP service must add that value itself, on each request. The Python SDK service and the `ant` CLI job get it sent for them. The condition for those two is a current install: whoever uses an SDK or the `ant` CLI for project tags needs the latest version, so the developer upgrades both before running anything.